The product manager at an online tutoring company has two requests on her desk. One team wants a lesson room with its own layout and controls. Another wants students to see the familiar Zoom meeting screen inside the company's site. She asks whether one toolkit covers both.

The Video SDK runbook in the Zoom plugin, a partner-built plugin in Anthropic's `knowledge-work-plugins` repository, separates the two cases. Zoom's Video SDK is for custom video experiences, meaning sessions the developer designs, and it is not the Zoom Meeting UI. The Meeting SDK is the choice for anyone who expects native Zoom meeting UI behavior or wants to embed a Zoom-native meeting experience.

By that rule, the custom lesson room belongs on the Video SDK, and the familiar meeting screen belongs on the Meeting SDK. The runbook makes this product check its first step.